A veterinary chain's Python reminder writer has spiffe-helper saving its SPIRE identity token (a JWT-SVID) to a file. The developer began a wrapper that opens the file and passes its contents to the client, then could not decide which argument should receive it.

No argument is needed. For Workload Identity Federation in file mode, the Anthropic Python SDK reads five environment variables: `ANTHROPIC_IDENTITY_TOKEN_FILE` (such as `/var/run/secrets/anthropic.com/token`), `ANTHROPIC_FEDERATION_RULE_ID` (the federation rule's `fdrl_...` ID), `ANTHROPIC_ORGANIZATION_ID`, `ANTHROPIC_SERVICE_ACCOUNT_ID` and `ANTHROPIC_WORKSPACE_ID`. Once they are set, the wrapper can be deleted and the client is built empty:

```python
import anthropic

client = anthropic.Anthropic()

message = client.messages.create(
    model="claude-opus-5-6",
    max_tokens=1024,
    messages=[{"role": "user", "content": "Write a vaccine reminder for a dog named Juno."}],
)
print(next(block.text for block in message.content if block.type == "text"))
```